Which flaws in a Claude API eval should its owner hear about before anything else? Those likely to turn the scores into active misinformation. Infrastructure errors may be counted as failures, or a missing answer treated as a negative one. The ground truth may be reachable, or the gold reference answers may come from one of the models being compared. The train/test split may be chosen by score, the noise floor may exceed the effect being sought, or the judge that grades outputs may be non-deterministic. These seven make up the top severity rank of an eval audit.